**Q: So is the whole idea behind learning-output-style that I'll pick up more by writing code than by watching Claude write it?**

Yes, that is its stated philosophy. The README of Anthropic's learning-output-style plugin holds that learning by doing is more effective than passive observation. It says the plugin changes your interaction with Claude from "watch and learn" to "build and understand," so that you develop practical skills through hands-on coding of meaningful logic. In line with that view, the plugin instructs Claude to request code from you at decision points, such as business logic and design choices, instead of implementing everything automatically.